**Q: Can Claude Code look over changes I wrote myself before I commit, or does it only write code?**

It isn't limited to writing code. Claude Code can review your uncommitted changes too. Point it at your working diff (the changes you've made but haven't committed yet) with a prompt such as:

```
look at my working diff and tell me what looks risky
```

This is the "review before commit" template from Anthropic's Claude Code communications kit. The wording asks Claude Code to report on risk, so what you're requesting is feedback to act on before you make the commit. For changes on critical paths, verify them yourself as well, because Claude can be confidently wrong.